**Clearing tool calls left waiting by an interrupted session**

Interrupting a Claude Managed Agents session (beta) can leave tool calls pending from the threads where a workflow run's agents work. Your client has to answer every one, including those it no longer wants executed. Which answer cancels a call depends on its kind. For a custom tool call that was already allowed, return a result that explains why in `content` and carries `is_error: true`. For a call waiting on confirmation, the cancelling answer is a denial, shown here with the Python SDK, with `event` as the waiting call's event:

```python
client.beta.sessions.events.send(
    session_id,
    events=[
        {
            "type": "user.tool_confirmation",
            "tool_use_id": event.id,
            "result": "deny",
        },
    ],
)
```